**My understanding is that Voyage AI only ships general-purpose embedders, so for our earnings-report assistant on Claude I'd have to settle for one of those. Right?**

No, Voyage AI also makes domain-specific embedding models, and one of them covers your case: `voyage-finance-2` is meant for finance-related tasks. Two others target different fields. Legal tasks go to `voyage-law-2`, while `voyage-code-4` serves code retrieval and agentic coding. Because Anthropic doesn't offer an embedding model, the vectors come from Voyage AI (or another vendor) rather than from the Claude API. Here is the call in Python with the `voyageai` package, which reads your key from `VOYAGE_API_KEY`:

```python
import voyageai

vo = voyageai.Client()
reports = ["Fourth fiscal quarter results and business updates"]
embds = vo.embed(reports, model="voyage-finance-2", input_type="document").embeddings
```